An equipment rental assistant resends much more than instructions on each turn: availability-lookup functions, their results, scanned manuals, customer photos and Claude's own earlier replies. The developer assumes that only the instructions can be reused cheaply.

Prompt caching on the Claude Messages API covers most blocks in a request:

- Tool definitions in the `tools` array
- Content blocks in the `system` array
- Text in `messages.content`, in user and assistant turns
- Tool use and tool result blocks, in user and assistant turns
- Images and documents, in user turns

Any of these can be cached in two ways. Automatic caching uses a single top-level `cache_control` field and applies the breakpoint to the last cacheable block. Explicit caching places `cache_control` on a chosen block. For the rental assistant's growing conversations, the top-level field is the suitable starting point.